**Review comments on a draft visibility plan for Claude Enterprise**

> "Visibility will consist of audit logs and an OpenTelemetry export."

The plan leaves out two of the three pieces. Visibility in a Claude Enterprise rollout rests on the Compliance API (conversation content plus audit log events), OpenTelemetry (how the surfaces are running), and retention (how long content is kept). These are what let the organization show later, with evidence, which members touched an account or what Claude produced in a sensitive conversation.

> "Audit logs will show us what members asked Claude."

They won't. Audit logs are metadata-only: admin and member actions, who did what when, without prompts or completions. The Compliance API carries content and includes the audit log events too, so name it here instead.

> "Once enabled, the Compliance API needs no further owner."

An unread record isn't a control. Route it to where security logs already go, such as a SIEM (security information and event management system) or the security tooling's central collection point, so the owner who reviews those logs sees Claude as one more source.

> "Telemetry from Cowork and Claude Code contains no prompts."

That holds by default only for Claude Code, whose telemetry is operational data unless the engineering team uses the documented opt-in for logging prompts. Cowork's export includes prompt content by default; filter it in the collector if policy requires.

> "Our custom retention window counts from the day each chat is created."

The count starts at a chat's last message and at a project's last update. For a chat kept inside a project, the project's window replaces the chat's.